**Getting built-in tools, permissions and caching by migrating an agent**

A developer with an agent on the OpenAI Agents SDK may want ready-made tools, control over what the agent touches, prompt caching that happens automatically, and a way to show progress or step in mid-run. Porting the app to the Claude Agent SDK supplies all of these: `Read`, `Edit`, `Bash` and `Grep` come built in, permissions are layered, and the event stream is directly accessible. They are inherited because the Claude Agent SDK and Claude Code share one runtime.